**Q: My HTTP client retries every 503 automatically, which has always seemed like the right thing to do. Is that safe for plugin uploads?**

Not for a 503 whose `error_code` is `registration_pending`. When Create Plugin (`POST /v1/organizations/plugins`) in the Claude Plugins API returns that code, the Plugin and its version were in fact stored, and their IDs are in the error's `details`. They just aren't usable in claude.ai yet.

Do not retry the create. The stored Plugin already holds the name, so a retry would come back as a 409 `plugin_name_taken`. Instead, take the Plugin's ID from `details` and create a version on that stored Plugin, which completes it. Have your client inspect `error_code` before retrying this call. The Plugins API is available to Claude Enterprise organizations only.